**A self-hosted on-demand Claude Code runner exits 0 when its work order gets superseded, correct?**

That was true only for versions 2.1.321 and 2.1.322, which had changed the exit code to 0. Claude Code 2.1.323 reverted the change, so an on-demand runner whose work order was superseded exits with code 1 again.

If you wrote a script against 2.1.321 or 2.1.322 that expects 0 in this situation, it will see 1 on 2.1.323. The revert applies to the self-hosted runner, and specifically to the on-demand runner in the superseded work order case.